`BetaToolError` is the exception that a tool throws in the Claude API's C# SDK tool runner (beta) to set the error content Claude receives. The tool runner is the SDK helper that executes tools when Claude calls them. Inside a `BetaRunnableTool`'s `Run` delegate, catch the underlying failure and throw `BetaToolError` with your own text. The runner turns it into a `tool_result` marked `is_error: true`. Any logging that should happen before Claude reads the error belongs in the same catch block.

```csharp
catch (HttpRequestException ex)
{
    // Log here if you need to inspect the failure before Claude sees it.
    throw new BetaToolError($"Weather service unavailable: {ex.Message}");
}
```